Decision, request, result, analysis: an example Claude Messages API response that uses web fetch moves through these stages in order. Claude first states in text that it will fetch, then issues the request with the URL, then the outcome appears, and finally text blocks hold the analysis, cited when citations are on. The middle stages are the `server_tool_use` and `web_fetch_tool_result` blocks in `content`, matched by ID as shown here with the nested document omitted.

```json
[
  {
    "type": "server_tool_use",
    "id": "srvtoolu_01234567890abcdef",
    "name": "web_fetch",
    "input": { "url": "https://example.com/article" }
  },
  {
    "type": "web_fetch_tool_result",
    "tool_use_id": "srvtoolu_01234567890abcdef",
    "content": {
      "type": "web_fetch_result",
      "url": "https://example.com/article",
      "retrieved_at": "2025-08-25T10:30:00Z"
    }
  }
]
```